**Boundaries between instructions and data in a Claude prompt**

Boundaries in a prompt mark where the instructions to Claude end and where the material to be analyzed begins. Take a request to analyze 20 pages of sales records. If the records are dropped into the prompt with nothing marking their start or finish, Claude might have trouble separating what it is being asked to do from the records themselves. Unclear boundaries of this kind make the author's intent harder for Claude to parse. Wrapping the records in XML tags, such as `<sales_records>` and `</sales_records>`, supplies the missing boundary.